**No role, no full manage: how did they create a credential?**

*Q: A Claude Code agent proxy credential creation event shows `via_full_manage` false, `via_entitlement_leg` false and no granting roles. How was this person allowed? Older events lack `via_account_assignment` entirely.*

Read `via_account_assignment` in the same `authorization_basis` object of the `ccr_agent_proxy_credential_created` activity (Compliance API, `GET /v1/compliance/activities`). It is true when an owner or admin directly assigned the actor as a manager of the Slack channel, rather than the actor holding a permission via a role; see the `ccr_channel_manager_added` activity. In that case `via_full_manage` and `via_entitlement_leg` are false and `granting_role_ids` is empty, which matches your pattern.

For the older events, the field is absent when they were recorded before direct channel-manager assignments existed. Treat absence as false.